One Claude session cannot pass user authority to another by relaying a message, as of Claude Code 2.1.166. If a permission request is relayed from a different Claude session, the receiver refuses it, and auto mode blocks it as well. Anthropic described this as hardening cross-session messaging, and it applies to messages relayed via `SendMessage`.